**Q: If I leave effort unspecified, do Claude Sonnet 5.5 and Claude Sonnet 5.6 run at the same level?**

No, the two models have different defaults for the effort setting. Claude Sonnet 5.5 defaults to `high`. Claude Sonnet 5.6 (`claude-sonnet-5-6`) launched on December 21, 2026 with a default effort of `medium`, and with thinking always on. A request that sets no effort therefore drops from `high` to `medium` when you change only the model ID. If your workload depends on the `high` default of Claude Sonnet 5.5, test several effort levels on Claude Sonnet 5.6 and then set one explicitly instead of relying on the default.